**When did it last run, and when is it due again?**

Managers at a wholesale bakery keep asking Luca when the automated report will arrive. He has been working out the next times by hand from a note in the team wiki.

The Claude API's Managed Agents beta reports them itself. In Anthropic's example response for List Deployments (`GET /v1/deployments`), the deployment carries a `schedule` object:

```json
"schedule": {
  "expression": "0 9 * * 1-5",
  "timezone": "America/Los_Angeles",
  "type": "cron",
  "last_run_at": "2026-03-16T16:00:09Z",
  "upcoming_runs_at": [
    "2026-03-17T16:00:00Z",
    "2026-03-18T16:00:00Z"
  ]
}
```

Its `type` is `"cron"`, `expression` holds the cron pattern, and `timezone` names the zone. Luca reads `last_run_at` for the most recent run and shows the managers the `upcoming_runs_at` array, which lists the upcoming run times.